Parent organizations in Claude Enterprise exist to centralize identity across all linked organizations. A parent carries no workloads, and Claude Console does not show it anywhere. Claude Console only ever lists the Claude Console organizations linked beneath the parent. As a result, the parent can't be selected in Claude Console when creating an Admin API key for the Compliance API, and its absence there is expected behavior.